The built-in browser, which comes with Claude Desktop for macOS, Windows, and Linux (beta), is separate from the user's own browser. Because of that separation, Claude working in the built-in browser doesn't see logins from the user's own browser unless the user chooses to import them. It is available on Pro, Max, Ultra, Team, and Enterprise plans, unless an organization's owner has turned it off.